# Welcome note: how our SDK code handles paused turns

Hi Priya,

Before you touch the agent service, here is how it uses Resumable Messages, the Claude Platform beta (header `resumption-2026-10-08`) that continues a paused turn from a token.

Start with the method namespace. The Claude SDK takes `resumption` on its beta Messages methods, so that is where our calls go.

We have two modes. In the interactive service, automatic resuming is on, and the tool runner (the SDK loop that executes our tools) and the thread helper (the SDK's wrapper for message threads) pick paused turns up for us. In the older worker it is off, so the tool runner ends when it reaches `max_tokens` or the server timeout. To continue such a turn on the thread helper, make a new tool runner on that thread, or send a request containing no messages. Don't pass the token around by hand there, since the helper attaches it.

Automatic resuming has gaps. It does not cover token counting or the Message Batches API. It also ignores requests where we fill in `thread` ourselves without the helper. Our Go worker spells that field `Thread`, as C# does.

You will see the SDK's fallback middleware in other repositories. Keep it out of this one. It returns an error as soon as a request enables Resumable Messages, and automatic resuming can't work alongside it. We rely on server-side fallback where it is available, with one limit to remember: when the SDK resumes automatically, the first request of a turn is the only one able to fall back on the server.

See you Monday.